A freight company's dispatch tool reaches Claude through Claude Platform on AWS. It summarizes driver notes with the Messages API and replans routes in Managed Agents sessions. Token spend jumped last month, and the team's spreadsheet of copied usage numbers cannot show which job caused it.

Both jobs can be traced with OpenTelemetry, a vendor-neutral standard in which each step of a request is recorded as a span. On Claude Platform on AWS, OpenTelemetry tracing is available for the Messages API and for Managed Agents, on all models.

With API tracing set up, the team sums `gen_ai.usage.input_tokens` and `gen_ai.usage.output_tokens` on only the `anthropic.model_request`, `anthropic.compaction` and `anthropic.session.outcome_evaluation` spans, which counts each token once. Span delivery is best effort, so the totals are not a complete record of API usage.